A solo practitioner named Dev Raman represents a bakery chain suing the contractor it hired to build an ordering app. He has contracts, status reports and email threads in a folder, depositions approaching, and no clear idea whom to question first.

Claude can analyze the record for him in two steps: Dev uploads the discovery documents, then tells Claude what he needs to understand about the case. His request can name each piece of work:

"I represent a bakery chain in a contract dispute with an app developer. Create a chronological timeline with document citations, analyze patterns around scope changes and deliverables, and identify our strongest evidence and key witnesses for depositions."

Claude then works from the uploaded files to answer those points. Dev verifies the cited document numbers, dates and quotes before relying on them in a brief.